An engineer at a small startup has built a wound-care gadget. He has two questions: which regulatory category does it fall into, and what rules decide that category?

The device resource table in the Clinical Trial Protocol skill, a Claude Code skill in Anthropic's anthropics/healthcare repository, gives one resource for each question under the category "Classification".

For the first, it lists the FDA Product Classification Database, used when determining a device's class and product code. The link is https://www.accessdata.fda.gov/scripts/cdrh/cfdocs/cfPCD/classification.cfm.

For the second, it lists the regulation 21 CFR 860, used when understanding classification criteria. The link is https://www.accessdata.fda.gov/scripts/cdrh/cfdocs/cfcfr/CFRSearch.cfm?CFRPart=860.

The skill's README cautions that its protocols are not medical, legal or regulatory advice and do not substitute for FDA Pre-Submission meetings or legal review.